Anthropic's suspension rights, which accompany its content reporting process for Claude, cover two kinds of repeated misuse. Anthropic may suspend users who frequently provide manifestly illegal content. It may also suspend the processing of notices, meaning the reports that people submit about content, for users who frequently submit notices that are manifestly unfounded. Both rights concern frequent behavior, and Anthropic provides a warning before a suspension takes place.